`/design` and `/slides`, the commands that start a design or slide deck in Claude Desktop on third-party (3P), also work in Code sessions in version 20.3155.0 or later, as long as the session runs on the user's computer. The design or deck opens beside the session. Claude's design and deck tools aren't available in Code sessions that run over SSH or in WSL, or that start through a launcher. Before version 20.3155.0, the tools aren't available in any Code session.